Streaming refusals in the Claude API are not errors on the wire. When a safety classifier stops a response, the stream closes in the normal way and sends no error event. The stop reason is delivered only at the end. Nothing changes in the events that the client received earlier, which means that the API has no way to take back text already on screen. Replacing that text is left to the app.